# Decision guide: plain import, ready-made mock, or your own stub in a Claude Code mod test

When testing a Claude Code mod with `claude plugin test`, choose your tool by what the code under test depends on. The mocks below are exported by the test kit in `claude-code/testing`. Each takes `on`, the test argument that registers stubs, which are hooks answering in Claude Code's place.

| The code depends on | Use | What you get |
|---|---|---|
| Nothing from Claude Code | A direct import | A unit test without the kit |
| `$.clock` | `mock.clock(on)` | A mock clock that the test advances |
| `$.env.get` | `mock.env(on, { CI: 'true' })` | Answers taken from those variables |
| `$.store`, with starting data | `mock.store(on, { count: 7 })` | A store seeded with those entries |
| `$.session.append` | `mock.session(on)` | A mock session with `appended()` |

**Plain logic.** A game's rules and similar plain functions need no mocks. A test file may import the mod's own files, along with sibling `.ts` helpers, and unit test those functions without the kit.

**Timers.** Because the test moves the mock clock forward itself, checking a timer involves no waiting.

**Stored values.** `mock.store` fits when the mod needs `$.store` answered from known entries. It has no return value, so it gives you nothing to inspect afterward. If the point of the test is what the mod saved, write the two `store` stubs yourself.

**Conversation rows.** Calling `appended()` on the mock session lists the rows that the mod added through `$.session.append`, with the oldest first. `mock.session` needs Claude Code v2.1.293 or later.